The operations bot at a travel-booking startup loses its connection while lowering a workspace's cap, and its author worries that retrying would lower it twice. It wouldn't. In Claude Platform's Rate Limits API, every entry sent to the Set Workspace Rate Limits endpoint sets or clears an absolute value, so the same request is safe to send again. This entry means 2,000 however often it arrives:

```json
{"type": "requests_per_minute", "value": 2000}
```

One hazard remains. A resend replaces any change that someone else made in between to the limiter types it names. If a colleague sets requests per minute to 3,000 before the bot retries, the retry puts it back to 2,000. Limiter types absent from the request keep their current values, so the bot should name only those it means to change. Calls use Admin API credentials; Claude Platform on AWS doesn't support setting workspace limits.